The position of `cache_control` in a Claude prompt should be the last block whose prefix is identical in all the requests meant to share a cache. Timestamps, per-request context and the incoming message make up a varying suffix. When a Messages API prompt has such a suffix, the breakpoint belongs at the end of the static prefix that precedes it, and it should not be set on the varying block.